`seed`, `reasoning_effort`, and `logprobs` are three of the fourteen simple request fields that the Claude API's OpenAI SDK compatibility layer ignores. The other eleven are `top_logprobs`, `metadata`, `prediction`, `presence_penalty`, `frequency_penalty`, `service_tier`, `audio`, `logit_bias`, `store`, `user`, and `modalities`. Setting any of them in a Chat Completions request to Claude has no effect.